Three bugs turn up in a conference-speaker research tool using `claude-opus-5-6`. A request to return to the previous page is refused as a bad address, so is a bare `example.org`, and a shortened link lands on an unapproved site.

All three trace to the `navigate` handler that your application supplies for the browser use tool (`browser_toolset_20260801`), and order matters. First accept the history keywords `"back"`, `"forward"`, and `"reload"`. Next treat a URL lacking a scheme as `https://`. Only then parse it and refuse anything but `http` or `https` with an error result. A Python sketch:

```python
from urllib.parse import urlsplit

def normalize(url):
    if url in ("back", "forward", "reload"):
        return url
    if not urlsplit(url).scheme:
        url = "https://" + url
    if urlsplit(url).scheme not in ("http", "https"):
        raise ValueError("scheme not allowed")
    return url
```

For the shortened link, compare the host with your domain allowlist again after redirects.